The `oss-review` skill in the ip-legal plugin of Anthropic's claude-for-legal repository says that a network API call does not trigger copyleft for most licenses. AGPL is the exception it names: under the network-interaction clause, serving the software over a network is distribution, so an AGPL component behind an API in a microservices architecture still triggers. The skill describes MPL as file-scope copyleft, meaning only the modified files carry copyleft and not the whole work. Claude therefore checks whether any copyleft files were modified.